The only IT technician at a regional museum has four leftover questions before a rollout of Claude Desktop on 3P (third-party). The curators ask about location details and incognito conversations, an archivist wants her laptop to stay on during long jobs, and the web developer asks for developer options.

Each question has a matching key in the Capabilities category of managed configuration:

- `locationMetadataEnabled`: Location metadata
- `incognitoChatsEnabled`: Allow incognito chats
- `keepAwakeEnabled`: Allow keep awake
- `developerModeEnabled`: Allow Developer Mode

The text after each key is its name in the app. Unless a key is labeled otherwise, he can set it in an MDM profile or the local configuration file, or return it from a bootstrap server. All four carry the Admin Console badge and so also work with Admin Console deployments.